On a shared whiteboard, a subtitle-checking team brainstorms every dangerous terminal command that Claude should be forbidden to run in its episode folders. Nobody can say when the list is finished.

The approach should be reversed. For the Claude API's bash tool (`bash_20250124`), where the application runs the commands that Claude requests, an allowlist is the better restriction, since a blocklist misses whatever its author failed to foresee. Anthropic's Python example tests the first token against nine names:

```python
import shlex

ALLOWED_COMMANDS = {"ls", "cat", "echo", "pwd", "grep", "find", "wc", "head", "tail"}

tokens = shlex.split(command)
executable = tokens[0]
allowed = executable in ALLOWED_COMMANDS
```

The full example also handles unparsable and empty commands before reading the first token. Even then, the allowlist is a tripwire for obvious mistakes rather than an enforcement boundary, so the team still runs the whole session in a container or virtual machine.